**Q: From memory, BindCraft accepts a design at pLDDT above 0.8 and i_pTM above 0.5. Have I got that right?**

Yes, those two match the AlphaFold2 (AF2) acceptance marks that the thresholds reference of Anthropic's binder-gauntlet skill lists for BindCraft (Pacesa et al., Nature 2025). The full set is pLDDT > 0.8, i_pTM > 0.5 and normalised i_pAE < 0.35, the last two being interface confidence measures. BindCraft also has a filter on the binder's bound-versus-unbound RMSD, which must be < 3.5 Å. Before you quote the AF2 marks, the reference says to verify them against BindCraft's `default_filters.json` file.